`CONNECTORS.md`, as shown in the create-cowork-plugin skill of Anthropic's knowledge-work-plugins repository, explains how tool references work in a plugin and then documents the plugin's connectors in a table. The example file states:

```markdown
Plugin files use `~~category` as a placeholder for whatever tool the user
connects in that category. Plugins are tool-agnostic.
```

Its connector table has four columns: Category, Placeholder, Included servers and Other options. The file is part of the `engineering-workflow` example plugin.